**Q: Whose credential should a job use when it ties an Amazon Bedrock project to an Enterprise Frontier Safeguards user profile? Ours runs under whichever engineer is on call.**

It needs a credential that belongs to an Organization Admin. In Enterprise Frontier Safeguards (EFS) on Amazon Bedrock, a user profile identifies an end customer to Anthropic, and the link attaches that customer's Bedrock project to it. The link is a POST to this beta endpoint, with the profile's ID in the path:

```text
POST /v1/user_profiles/{profile_id}/providers/aws/bedrock_workspaces
anthropic-beta: user-profiles-bedrock-workspaces-2026-10-21
```

The body has two fields. `workspace_arn` is the project's ARN, and `application_token` is the token that AWS issued for the project. The Anthropic SDK offers no method for this endpoint, so your job sends it as a custom request.